**Who owns what: a responsibility split for Claude's shell and file tools**

Teams adding the Claude API bash or text editor tool should settle early which duties belong to Anthropic and which belong to their own code.

*Anthropic defines the input schema.* It is built into the model and cannot be modified. You switch on the bash tool with two fields, and you leave `input_schema` out:

```json
{"type": "bash_20250124", "name": "bash"}
```

Writing your own tool and naming it `"bash"` gives you a user-defined tool, with none of the built-in behavior.

*Claude requests an action.* Its part is a `tool_use` block, the piece of a response that asks for a tool to be run.

*Your code executes.* It performs the action locally and reports back in a `tool_result` block.

*Your application remembers.* The API is stateless, so the shell session and the filesystem live on your side from one turn to the next.

*You host the isolation.* Anthropic provides no sandbox for client-side tools. If commands are to run in a container or a virtual machine, you operate it.

*You police commands.* They are untrusted model output. Run them in a container, a VM or under a restricted user. Permit only executables on an allowlist, refuse `&&`, `|`, `;`, `` ` `` and `$()`, apply timeouts and resource limits, and log each command. A blocklist is not sufficient.

*You police paths.* Each `path` in a text editor call is equally untrusted. Fix one project root, resolve the path to its canonical form before any command executes, and turn the request down when the resolved location lies outside that root.